**Which argument flag to use in the MCP Inspector CLI**

The MCP Inspector CLI (`mcp-inspector --cli`) runs a single request against a Model Context Protocol server. Three of its flags carry tool and prompt arguments, and the method and the shape of your data determine the choice. In the commands below, `<server>` is the stdio command, URL or config entry to connect to.

**Calling a tool with a few values: `--tool-arg`.** Write `key=value`, once per argument, and let the tool's input schema type each value. A string property keeps your exact text, so `version=1.10` is sent as `"1.10"`. Properties of type `number`, `integer`, `boolean`, `object` or `array` are JSON-parsed, and a mismatch exits `1` with a usage error naming the key.

```bash
mcp-inspector --cli <server> --method tools/call --tool-name mytool \
  --tool-arg key=value --tool-arg count=1
```

**Calling a tool with a ready-made object: `--tool-args-json`.** This flag takes all arguments at once and bypasses `key=value` parsing, so the command below sends the string `"10001"` and not a number.

```bash
mcp-inspector --cli <server> --method tools/call --tool-name mytool \
  --tool-args-json '{"zip":"10001"}'
```

It does not override the schema. String values still go through schema conversion, which means a string survives as a string only if the property is typed as a string or isn't declared at all. The two tool flags are mutually exclusive, so each call uses one or the other.

**Getting a prompt: `--prompt-args`.** The `prompts/get` method takes `--prompt-name` and, optionally, `--prompt-args` in `key=value` form. No typing rules apply, because prompt arguments are always strings. Each value is sent verbatim: `price=1.50` becomes `"1.50"`, and `q=` becomes `""`.